**Making the case for the work**

A head of platform engineering wants two people for a quarter to bring order to the AI tool connectors on company laptops: component lists, an update routine and a response plan for flaws. Her director asks whether the effort has value beyond this one kind of software.

The connectors are local Model Context Protocol (MCP) servers, and the work often does double duty. Software supply chain regulation, for example the EU Cyber Resilience Act, increasingly expects exactly these practices: SBOMs (software bills of materials, listing a program's components), update processes and vulnerability handling.

In MCP terms, her plan requires an SBOM before a server joins the allowlist, pushes fixed, pinned versions through an approved channel, and prepares for a fleet incident by being able to find instances, block egress and rotate credentials. Administrators should keep their own regulatory context in mind while setting these up.